**Creating and editing call pickup groups in Zoom Phone**

Adding a group call pickup object in Zoom Phone is a POST (`addGCP`), and listing the existing objects is a GET (`listGCP`). With a group's ID, a GET fetches the call pickup group (`GetGCP`), a PATCH updates its information (`updateGCP`) and a DELETE removes it (`deleteGCP`). The Zoom plugin's Phone API reference in anthropics/knowledge-work-plugins lists these operations under the Group Call Pickup tag, on these two paths:

```
/phone/group_call_pickup
/phone/group_call_pickup/{groupId}
```